**Connected apps in Claude artifacts**

Connecting apps to a Claude artifact lets that artifact read from and write to tools such as Asana, Google Calendar, and Slack. An artifact is something Claude builds for you, like a dashboard or a small interactive tool, that opens beside the conversation. It can use any app you've connected to Claude, including custom connectors you set up yourself. App connections for artifacts are offered on the Pro, Max, Ultra, Team, and Enterprise plans, in Claude on the web and on desktop. The Free plan doesn't include them.